Narrowing Compliance API results on Claude Platform to certain activity types fails if the filter is sent as `activity_types`. The request is not run with the filter dropped. It is refused with HTTP 400 and type `invalid_request_error`, because undefined query parameters are rejected. The error message quotes the offending name and proposes the one that the endpoint defines. Array filters end in a pair of empty brackets, so the name to send is `activity_types[]`.